**Seeing every slide before a board meeting**

A finance analyst asks Claude to build a quarterly review deck and wants someone to look at how each slide actually appears before it goes out. The pptx skill, found at `skills/pptx/SKILL.md` in Anthropic's GitHub repository anthropics/skills, gives Claude a fixed recipe for this. It converts the presentation into one image per slide so that each can be inspected visually. The four commands run in this order:

```bash
python scripts/office/soffice.py --headless --convert-to pdf output.pptx
rm -f slide-*.jpg
pdftoppm -jpeg -r 150 output.pdf slide
ls -1 "$PWD"/slide-*.jpg
```

The first line makes a PDF from the deck, the second deletes images from earlier runs, the third renders the PDF pages as JPEG files, and the fourth prints their absolute paths. The skill's required visual check then has Claude inspect every one of those images.